A *sourced* outside-processing line, in Anthropic's Claude for Manufacturing plugin, is one where the `supplier-quote-request` skill ran a sourcing event and the buyer recorded a decision. The `quote-build` skill prices such a line from the awarded break in the selection record, defined in `shared/contracts/supplier-bid.md`. On the internal sheet it cites the supplier, `bid_ref`, bid date, `decided_by` and `decided_at`. The production lead time goes into the date check, and the supplier's name and price stay off the customer quote.